A puzzle-magazine developer expected Claude Opus 5.6 to be refused on Amazon Bedrock until she changed a setting. Her first request worked, and she wants to know why.

A colleague had turned on data retention in that AWS account and region to use Claude Fable for a fiction column. The setting isn't tied to one model. It applies across the AWS account in each region where it was set, although a project can also have its own setting.

Claude Opus 5.6 runs only in a mode that retains prompts and responses unless Anthropic or AWS has confirmed the account for zero data retention. This account has no such confirmation, so the existing setting let the request through, and her Claude Opus 5.6 prompts and responses are retained too. In a region or project with different settings, she should check before assuming the same result.